**Q: Budgeting infrastructure for a Claude computer use project. Do we need our own machines, or is the desktop part of the API?**

Plan for your own. Computer use, the tool that lets Claude work a desktop through screenshots, mouse and keyboard, runs on the client side. Your application supplies the desktop environment and executes every action that Claude requests, and that environment has to be a sandbox, for example a dedicated virtual machine or a container with minimal privileges.

Anthropic's part is narrower. It processes the screenshots and the action requests in real time. It does not host the environment, and it does not retain the data. Two items therefore belong on your side of the budget: the sandboxed desktop and the code that performs the actions.